A solo developer built a slide-deck drafting agent on the Claude Agent SDK and never wrote any code that assembles the message list. A migration step for Claude Opus 5.6 says to look for edits to earlier turns, and there seems to be nothing to search.

The rule in question is that conversations on Claude Opus 5.6 need to be append-only. Whenever a `thinking` block is sent back, the Claude API runs a prefix check on the `system` prompt, the `tools`, and the messages before that block, and by default a change produces a "bound to a different conversation" 400 error.

When a product such as the Claude Agent SDK manages the history, the developer's step is to find out whether the prefix check affects that setup. Having written no history code doesn't answer the question in either direction.